**We're about to repoint a worker at the new ZDR workspace. Could anything it relies on go missing?**

Possibly. Some Claude Platform resources are scoped to a workspace, and a workload that changes workspaces can't reach those resources from its old one. Before the move, check which resources are workspace-scoped and whether your worker depends on any of them.

Also check whether the worker serves just one traffic group. If it handles both end customers eligible for zero data retention (ZDR) and end customers who aren't, don't pin it to a single workspace. Have it choose the workspace for each request from your eligibility results, so eligible customers go through the ZDR workspace and the others go through the one with 30-day retention.